**Q: Baton works the same in a claude.ai chat as it does in my terminal, right?**

No, it doesn't. The Baton plugin, which keeps tasks, decisions and next steps across sessions, runs in Claude Code. Its marketplace listing names three places for that: the terminal, the IDE, and the Code tab of the desktop app. In a claude.ai chat, Baton's hooks do not load. Those four local hooks are what keep each task as a folder with a logbook, so use one of the three Claude Code surfaces when you want them running.